Rafael, a technical writer, tries to add his company's plugin catalog from his claude.ai user settings and gets only "Marketplace couldn't be added". He is puzzled, since the catalog's GitHub Enterprise Server (GHES) instance is already configured for the organization and his colleagues use it.

The first thing to check is whether his own GitHub Enterprise account is connected to Claude. A plugin marketplace added in user settings is fetched with the submitting user's connection, so this generic error appears even when the instance is set up and other users are connected. On other claude.ai surfaces, the same gap usually shows as "Repository not found. If it's private, GitHub access is required".

Rafael connects his account from the repository picker on claude.ai/code, then adds the marketplace again. GHES support is limited to Team and Enterprise plans.